**When an MCP tool returns structured data but no text (TypeScript)**

Some Model Context Protocol (MCP) tool results carry structured data without any non-empty text block. MCP's TypeScript client tutorial (SDK 2.0.0 or higher) handles this in `toolResultContent` by giving Claude the data as a JSON string inside an ordinary Messages API text block. When the result already includes a text block with content, no JSON block is added.

```typescript
content.push({
  type: "text",
  text: JSON.stringify(result.structuredContent),
});
```

The data being serialized comes from the `structuredContent` field of the `CallToolResult`.